**Q: How do I ask Claude about just one area of a whiteboard?**

Drag a box around it. In Claude Whiteboards, the beta shared board that Anthropic announced on November 10, 2026 for brainstorming with your team and Claude, drawing a box around a part of the board is how you ask Claude about that part. After a retro, for example, where everyone has added notes and Claude has grouped them by theme, you could drag a box around one group of notes and ask Claude about those.